Code that works with Claude Enterprise RBAC groups and roles through Anthropic's Admin API loses three fields, silently, on API version `2026-10-21`. A role's `name` is gone from list and retrieve responses; use `display_name`. When listing, adding or removing group members, `group_id` is gone; use `rbac_group_id`. Creating, listing, retrieving or updating a group no longer yields `roles`, and the field to read there is `role_ids`.